"A shop drawing, not a landing page" is the phrase that sums up how HTML pages from the Claude for Manufacturing plugin should look. The pages serve as working tools in a plant, whether a cost-basis sheet, a bad-actor ranking, a morning production report or a data quality report, so being legible and defensible counts for more than being flashy. Marketing gradients and hero banners are excluded. The phrase and the rules behind it come from the plugin's artifact style guide, `shared/artifact-style.md`.